**Subagents compared with output styles in Claude Code**

A subagent in Claude Code is a helper for a focused task, with its own instructions, model, and tools. It works in a separate context under its own system prompt and sends a summary back to the conversation. An output style doesn't create a helper. It sets the role, tone, and format of Claude's responses across the session, so a subagent is the better fit for delegating focused work.